A fintech developer runs a collector that fetches the transcript of each cloud conversation as soon as it appears in a listing. Brand-new conversations sometimes answer 404, and his code marks them as lost.

The field to check is `status`. In the Compliance API for Claude Enterprise, a remote session has one of five statuses: `pending`, `active`, `paused`, `archived`, or `failed`. A session is `pending` while it is being provisioned and has no transcript yet. For such a session, `GET /v1/compliance/apps/sessions/remote/{session_id}/messages` returns 404 until provisioning completes. The collector can set `pending` sessions aside and request their transcripts later.

None of the five values signals deletion. Sessions that have been deleted are never returned, so the collector will not see them in the list.